An accountant, Henrik, has a client who was paid in a coin Henrik has never heard of. He wants to look it up, read about it and check its current price from within Claude, and he asks which tools exist for such lookups.

The CoinMarketCap plugin for Claude publishes its tool list in the Claude marketplace. Seven of the names concern searching, coin data and market-wide figures:

```
search_cryptos
search_crypto_info
get_crypto_info
get_crypto_quotes_latest
get_crypto_metrics
get_global_metrics_latest
get_global_crypto_derivatives_metrics
```

Going by the names, `search_cryptos`, `search_crypto_info`, `get_crypto_info` and `get_crypto_quotes_latest` are the closest match to Henrik's task, while the two tools with `global` in the name point at the wider market. The marketplace listing gives these tools by name only. Its general description does mention real-time price quotes, global market metrics and derivatives data.